**Identifying which membership to delete**

To say which service account should leave which workspace, a Claude API request places two string values in its URL path. The workspace's ID comes first, after `/v1/organizations/workspaces/`, and the service account's ID comes last, after `/service_accounts/`. An `anthropic-version` header may be sent, for example `anthropic-version: 2026-10-21`, but it is optional. The two values are the `workspace_id` and `service_account_id` path parameters of Delete Service Account Workspace Member.